Hannah leads a small web team and wants to quiet some expected sandbox denials in Claude Code. She isn't sure how to say which command and which path she means, or where the configuration belongs.

The setting is `sandbox.ignoreViolations`, and its value is an object. Each key is a substring that Claude Code matches against the command, and the key `*` matches every command. Each value is an array of substrings of the violation to ignore for that command, usually filesystem paths:

```json
{
  "sandbox": {
    "ignoreViolations": {
      "*": ["/etc/hosts"]
    }
  }
}
```

To narrow the rule, Hannah replaces `*` with a substring of one command. The setting is unset by default, meaning every violation is reported. It can go in any settings file (user, project, local, or managed), with limits on project and local settings. Ignored accesses remain blocked.